**"Git LFS is required by this repository but is not installed"**

*Got this in Claude Desktop while opening a repo in the Code tab. I have Git already, so what else does it want?*

The message is about Git LFS, which this repository needs and which isn't on your machine yet. Download and install it from git-lfs.com, then run:

```bash
git lfs install
```

After that, restart the Claude Desktop app. A missing Git LFS install is also one of the possible causes of the `Failed to load session` error in the Code tab, alongside a folder that no longer exists and file permissions that block access.